**Q: Breaking change in my MCP extension. Keep the same name?**

No. SEP-2133 (created 2025-01-21) says that a breaking change within a Model Context Protocol extension MUST use a new extension identifier. The identifier is the unique `{vendor-prefix}/{extension-name}` string that clients and servers use as a key when they advertise support for an extension. With the OAuth client credentials extension as the example, the change looks like this:

```text
Original:              io.modelcontextprotocol/oauth-client-credentials
After breaking change: io.modelcontextprotocol/oauth-client-credentials-v2
```

The new-identifier rule is stated for breaking changes. Minor updates, bug fixes and non-breaking enhancements are managed by the extension repository maintainers without a new SEP. SEP-2133 is a Final historical record, so confirm present rules in the current MCP specification.